Three weeks ago, a wedding photographer invited a couple to view a Claude chat containing their shot list. She has heard nothing back and wonders whether they even use Claude.

The share dialog for that chat tells her part of the story. An invite to a shared Claude chat is marked Pending until the person opens it, so a Pending label means it hasn't been opened yet. The label says nothing about accounts: Claude never tells the sharer whether an email address has a Claude account, and all invites look alike to her until they're opened.

Timing matters here, because a pending invite expires after 30 days if it isn't opened. A reminder to the couple this week would be sensible. If she mistyped an address, she can remove the pending invite at any time.